An investment committee member opens a peer comparison and finds deeply nested formulas and no explanation of why these particular measures were picked. She cannot follow the reasoning well enough to challenge it. The comps-analysis skill in Anthropic's financial-services repository is designed to produce something she could follow. It teaches Claude comparable company analysis, and one of its principles is "Transparency beats complexity," meaning simple formulas everyone understands. Its formula reference shows a margin as a plain ratio of two cells:

```excel
=B7/C7                   // Simple ratio (Margin)
```

A second principle, "Document your choices," tells Claude to explain in a notes section which metrics were chosen and why. The skill's output checklist then verifies, before delivery, that the notes section documents sources and methodology. A reader in her position would find the reasons for the metrics, the sources and the method in those notes.